**"It only checks, so why is it refused?"**

An on-call developer at a karaoke-playlist service suspects that the saved sign-in for an outside music catalog has gone bad. His account is read-only. He can see the entry, but asking the platform to test it gives HTTP 403.

On Claude Models on Google Cloud (Anthropic managed), checking an MCP OAuth credential stored in a vault (the resource that holds credentials) has its own IAM permission, `vaults.verify`. It authorizes exactly one route:

```
POST /v1/vaults/{vault_id}/credentials/{credential_id}/mcp_oauth_validate
```

His role, `roles/claude.viewer`, contains only `get` and `list` permissions. Seeing the entry works through `vaults.get`, but `vaults.verify` is neither a `get` nor a `list`, so the Viewer role cannot run the check. He can hand the call to a colleague with `roles/claude.user` or `roles/claude.admin`, or be granted one of those roles on the Google Cloud project.